**Measuring how long a sandbox work item takes**

To see the time between a poll returning a work item and the end of its handling, read the span that the Anthropic SDK creates per item. In a self-hosted sandbox, two SDK helpers claim work items: the environment worker and the work poller. If they claim three items, they produce three OpenTelemetry spans. These helpers, in the Python, TypeScript, and Go SDKs and the `ant` CLI, name each one `anthropic.environment.work`.